**I'm writing a status legend for our team wiki. Which states can a Linked billing app be in?**

There are four, displayed for each app on the OAuth apps page of the Claude Console. Linked billing is in beta on the Claude API.

| Status | Meaning |
| --- | --- |
| **Testing** | You haven't published the app yet. |
| **In review** | Anthropic is reviewing the app, or a change to it. |
| **Not approved** | Anthropic reviewed the app or the change and didn't approve it. |
| **Active** | The app is live, and any eligible customer can link to it. |

Note in your legend that **In review** and **Not approved** can each refer to a change as well as to the app itself.